An organization administrator keeps a spreadsheet of which GitHub repositories each Claude Tag Bundle opens to Claude, and the sheet goes stale whenever a team renames a repository. The Claude API has a beta endpoint that replaces the sheet: Get Bundle Repositories, called as `GET /v1/organizations/claude_tag/bundles/{bundle_id}/repositories`. For one Bundle, it reports the GitHub repositories where Claude is granted write access or read-only access, and it uses their current names, so a rename is reflected in the answer.

The administrator should know two gaps before treating the result as a full inventory. Access to repositories belonging to a personal account is not returned. Any access that Claude's GitHub App cannot use at the moment of the call is also omitted.